**Fast mode in Claude Code cloud sessions**

Fast mode, the configuration that speeds up supported models for a higher per-token price, works in Claude Code cloud sessions as long as the account has it available. Both kinds of hosting qualify: Anthropic-managed infrastructure, and a self-hosted runner on the Anthropic API. The session's environment needs Claude Code v2.1.271 or later. Cloud sessions follow the ordinary fast mode requirements, such as usage credits being turned on for subscription plans.